`option.WithConfig`, `option.WithProfile` and `option.WithFederationTokenProvider` lost to `ANTHROPIC_API_KEY` and `ANTHROPIC_AUTH_TOKEN` in version 1 of the Anthropic Go SDK. In v2, which uses Claude API version `2026-10-21`, a single credential option given to `anthropic.NewClient` is used as it is. No credential is read from the environment or from a profile on disk.

```go
// v2: uses the "work" profile even if ANTHROPIC_API_KEY is set
client := anthropic.NewClient(option.WithProfile("work"))
```